Reasoning that every `POST` makes something new, a developer at a car-wash membership app granted a deployment role only the permissions for creating things. New assistants appear as expected, yet changing an existing one fails.

Claude Platform on AWS updates several resources with a `POST` to their ID route, and AWS IAM authorizes that route with the matching `Update` action, not the `Create` one. The failing call, `POST /v1/agents/{id}` for Claude Managed Agents, needs `UpdateAgent`. The same pattern holds for three other resources:

- `POST /v1/user_profiles/{id}` needs `UpdateUserProfile`.
- `POST /v1/organizations/workspaces/{id}` needs `UpdateWorkspace`.
- `POST /v1/organizations/external_keys/{id}` needs `UpdateKey`.

Adding `aws-external-anthropic:UpdateAgent` to the deployment role fixes the problem. That one action also authorizes the request when it carries the `anthropic-beta` header, because beta variants of a route need no separate IAM action.